**Checking tool fit and parameters before a Wolfram Alpha lookup**

Before requesting a lookup, Claude checked that the tool matched the question and that it had the input the tool required. This appears in the sample output of the April 3, 2024 Claude Cookbook recipe on the Wolfram Alpha LLM API, which uses the Python `anthropic` SDK and `claude-haiku-5-5`. For the distance to Mars, Claude noted that the tool provides scientific data like astronomical distances and that no additional information was needed. For the square root of 1764, it pointed to a mathematical calculation and a request that already supplied the query. The required input was `search_query`, the tool was `wolfram_alpha`, and the reasoning sat inside `<thinking>` tags.